**Having a second model take over a refused turn**

To get a second model to take over a refused turn rather than start it again, include every complete content block of that turn at the end of the conversation. Blocks from the refused response count too. The reply from the new model begins with a `fallback` block, and its `content` belongs in the existing `assistant` message, not a separate one. This is the take-over choice for `messages` when retrying with a resumption token under Resumable Messages, a Claude API beta enabled with the header `resumption-2026-10-08`.